**Decision guide: do you need matter workspaces?**

The `matter-workspace` skill belongs to the commercial-legal (Commercial Counsel) plugin in Anthropic's claude-for-legal GitHub repository. It was written for practitioners in private practice who serve multiple clients, in solo, small-firm or large-firm settings. Each workspace isolates one client's or engagement's context so that nothing leaks between matters. Workspaces are off by default.

**If you are in-house with one client,** leave them off. In-house users run at practice level only, from the profile in `~/.claude/plugins/config/claude-for-legal/commercial-legal/CLAUDE.md`. Calling the skill anyway causes no error: it tells Claude to read that file first, check `## Matter workspaces`, and, on finding `Enabled` set to `✗`, explain that the disabled state is the expected one for such a practice. The skill does not run in that state.

**If you are in private practice and setting up for the first time,** workspaces turn on during cold-start, the interview that writes the practice profile on first use.

**If you are configured as in-house but work across multiple clients,** there are two ways to enable them. One is to repeat the interview and select a private-practice setting, which is what Claude is told to suggest:

```
/commercial-legal:cold-start-interview --redo
```

The other is to edit `## Matter workspaces` in the practice-level `CLAUDE.md`.

**If workspaces are on but a task belongs to no particular matter,** there is no need to disable them. Run `/commercial-legal:matter-workspace none`, which sets the `Active matter:` line under `## Matter workspaces` to `none — practice-level context only`. That line alone determines which matter is active, with no other state file, and `switch <slug>` edits it when you return to a matter.